**Design note: where to put the workload identity pool for Claude Tag**

*Context.* Claude Tag reaches Google Cloud through workload identity federation: Claude presents a short-lived identity token to a provider in a workload identity pool that the organization creates. The pool can live in any Google Cloud project, and that project doesn't have to own the resources Claude uses. Placement matters when the pool's project is inside a VPC Service Controls perimeter that restricts `sts.googleapis.com`, because the token exchange then needs an ingress rule.

*Constraint.* That ingress rule can't be narrowed to Claude. Google requires it to allow any identity (`ANY_IDENTITY`). Once it is in place, anyone can send a token to every workload identity pool in the project, including pools that have nothing to do with Claude. Whether a token is accepted is still up to each pool's provider.

*Option A: share a project with other pools.* The rule then covers all of them. Two checks come before the rule is added. Claude's provider must have its attribute condition, the setting that decides which tokens to accept. Every other provider in the project must accept only tokens the organization trusts.

*Option B: give Claude's pool a project of its own.* Other pools stay out of the any-identity rule, since they are not in the project it applies to. The attribute condition on Claude's provider still has to be confirmed before the rule goes in.

*Decision.* Choose Option B when the goal is to keep other pools out of the rule. Option A depends on completing the review of every provider first. In either layout, a perimeter change can take up to 30 minutes to take effect.